An engineering manager at an events company has to put a Zoom integration on the quarterly roadmap. He wants milestones his director can follow instead of one long block marked "build it."

When Claude plans such a project with the plan-zoom-integration skill, part of the partner-built Zoom plugin in Anthropic's knowledge-work-plugins repository, the skill supplies the divisions. The fourth step of its workflow says: "Break implementation into phases: prototype, core integration, reliability, and launch."

So the manager's roadmap gets four named phases in that order: prototype, core integration, reliability, launch. Reliability is a phase of its own, listed after the core integration and before launch. These appear in the finished plan under delivery phases, one of the items the skill lists as output.